Staging and production at a florist-delivery company use different mail servers: production demands a login, and the staging relay accepts mail without one. The developer needs to describe both to self-hosted Claude Managed Agents so that risk detection alerts can be sent.

The `mail` block of the settings file holds `host`, `from`, a `recipients` list and `username`:

```yaml
mail:
  host: smtp.example.com
  from: cma-server@example.com
  recipients:
    - alerts@example.com
  username: mailer
```

The password stays out of this file. For production, it is set in the server's environment as `CMA_MAIL__PASSWORD`. For the staging relay, which needs no sign-in, the developer removes `username` and sets no password at all. The two belong together: with only one of them set, the server can't send email.